# Two kinds of project in the Compliance API

Claude Enterprise organizations can read their claude.ai projects through the Compliance API, which covers two kinds of project. A *classic project* bundles chats. A project in the *new projects experience* is a single ongoing conversation in which Claude coordinates related work and opens a thread for each task. The project endpoints do not separate the two: both arrive in one list and carry the same fields.

The `is_coordinated` field identifies the kind. Its value is `true` for the new projects experience and `false` for a classic project. The IDs look different too, with `chan_` at the start of a new-experience project's ID and `claude_proj_` at the start of a classic one. A project ID should still be handled as an opaque string, and `is_coordinated` is the field to test.

Because the fields are shared, one of them changes meaning with the kind. A project in the new projects experience contains remote sessions, in which Claude runs the work, in place of chats. For such a project, `chats_count` is a count of those sessions, and it goes up to 5,000.

User deletion also looks different through the API:

| Behavior | Classic project | New projects experience |
| --- | --- | --- |
| `is_coordinated` | `false` | `true` |
| ID prefix | `claude_proj_` | `chan_` |
| Conversations held | Chats | Remote sessions |
| After a user deletes it | Remains in the list with `deleted_at` set | Project and its files are no longer returned, and its sessions are deleted with it |

An integration that detects user deletions only by watching `deleted_at` on listed projects sees classic deletions, but it has no entry to inspect for a deleted new-experience project.